A project manager, Deshawn, is preparing a handoff checklist for two contractors. One will do user-level messaging in Zoom chat and the other will build a bot. He needs to know which keys each should collect.

The lists differ, as the credentials summary in the Zoom plugin's Team Chat setup guide shows (the plugin is in Anthropic's knowledge-work-plugins repository). Zoom's Team Chat API, for user-level messaging, requires only the Client ID and Client Secret.

The Zoom Chatbot API requires five credentials: Client ID, Client Secret, Account ID, Bot JID and Secret Token. The first three are under App Credentials → Development. The Bot JID is under Features → Chatbot → Bot Credentials, and the Secret Token is under Features → Team Chat Subscriptions. Deshawn writes two items for the first contractor and five for the second.